# Welcome note for new Claude Tag channel managers

You've been made a channel manager for Claude Tag, which is Claude in Slack. On our Enterprise plan, this role lets you set up Claude in the channel assigned to you without being an Owner.

**Find your cards.** Select **Configure** in any Claude reply in the channel. The **General** tab shows you a **Default model** card, and **Tools and access** shows cards for repositories and access bundles, the collections of credentials and plugins Claude uses in the channel. Teammates who don't hold the role won't see these cards, so seeing them confirms that your access works.

**See what's assigned to you.** Visit `claude.ai/admin-settings/claude-tag` for your list of channels. You can view organization and workspace settings there, but you can't change them.

**Edit the instructions.** Channel instructions are yours to update. That holds even where the scope's **Channel member edits** setting is **Block**.

**Recognize a suspension.** You may try to save and get an error saying the channel's configuration was suspended by an administrator. It means the channel's own bundle was detached from the channel. While it stays detached, none of the channel's managers can save settings for it, and you won't be given a new bundle. Ask an Owner or a Claude Tag admin, a member who holds the **Claude Tag Admin** permission, to attach the bundle again, which restores your access.